`ant apply --dry-run -v` and `ant apply` form a preview-then-apply pair for Claude Managed Agents definition files in the `ant` CLI.

```sh
ant apply --dry-run -v agents/<name>.md environments/<name>.yaml
ant apply agents/<name>.md environments/<name>.yaml
```

The first line prints the whole plan, field by field, and modifies nothing. The second asks before creating, and running it again after an edit updates the resources. Each file is named on its own. Given `.` or a directory, the command walks it and also creates whatever else looks like a resource, including a Claude Code plugin's `agents/*.md` and `skills/*/SKILL.md`.